# Claude Mythos on the Pro plan needs usage credits

Elif hunts bug bounties in the evenings and pays for Claude Pro. She was just approved as an individual researcher and plans to spend her usual subscription allowance on Claude Mythos 5.2.

Her approval is for Defense Access, the tier of the Cyber Verification Program (CVP) that individuals can apply for. CVP adjusts Claude's cyber safeguards for verified security professionals, and every tier includes Claude Mythos models such as Claude Mythos 5.1 and Claude Mythos 5.2. On Pro, access turns on automatically after approval.

Her plan's allowance won't cover Mythos, though. Claude Mythos models follow the same usage rules as Claude Fable models, and on the Pro plan, Mythos models are available only with usage credits. Elif needs usage credits to run Claude Mythos 5.2 on her Pro account.